**Q: MCP Go SDK, tool handler. I have a string. How do I send it back?**

Wrap the string in an `mcp.TextContent`, put that in the `Content` slice of an `mcp.CallToolResult`, and return the result followed by two `nil` values:

```go
return &mcp.CallToolResult{
	Content: []mcp.Content{
		&mcp.TextContent{Text: result},
	},
}, nil, nil
```

Here `result` is your string. A tool handler, the function that executes a tool's logic in the Model Context Protocol (MCP) Go SDK, returns `(*mcp.CallToolResult, any, error)`, so the two trailing `nil`s fill the `any` and `error` positions. Both structs are passed as pointers, which is why each has a leading `&`. The types come from the package `github.com/modelcontextprotocol/go-sdk/mcp`.